A team lead reviewing how her developers launch Claude Code notices that one of them passes `--allow-dangerously-skip-permissions` and then sends sessions off to run unattended. She wonders whether moving a session out of the terminal hands it powers it didn't have before.

It doesn't. Running `/background` (alias `/bg`) moves the conversation into a background session, which runs without a terminal attached and appears in agent view (`claude agents`, in research preview). `--allow-dangerously-skip-permissions` is one of the launch flags that carry through to that session. Carrying it has one effect: the `bypassPermissions` permission mode stays reachable in the backgrounded session.

The flag grants nothing new in the move. To use `bypassPermissions`, the developer's acceptance of the bypass disclaimer must still be on record.